**If I edit my agent's prompt in Claude Managed Agents and it turns out worse, how do I get back to the old behavior?**

Use agent versions. In Claude Managed Agents (beta, header `managed-agents-2026-04-01`), every update that actually changes an agent creates a new version on the server. A session can be pinned to one specific version, which lets you promote a new version or roll back to an earlier one without a deploy.

Pinning happens when you create the session, through the `version` key of the `agent` argument. In Python:

```python
session = client.beta.sessions.create(
    agent={"type": "agent", "id": agent.id, "version": agent.version},
    environment_id=environment.id,
)
```

`agent` is the object from `client.beta.agents.create(...)`, and `environment` comes from `client.beta.environments.create(...)`. To roll back, create sessions with the earlier version in that `version` key.